What opportunities does AI hold for domestic work, and what harms? A cohort of home care council members took those questions to technology leaders in San Francisco, nearly two years before Alistair Stephenson described the trip in a Q&A with Anthropic. By his account, research, worker organizing, and governance came first, with no assumption that AI was a silver bullet. The organization behind the visit was the National Domestic Workers Alliance, which built the AI support tool Ask Aya.